A form-builder product generates a different JSON output schema for each customer's form and asks the Claude API to return answers in that shape using structured outputs. As customers multiply, some calls fail with a 429 whose error code is:

```
schema_compilation_rate_limit_exceeded
```

This 429 concerns schema compilation. The organization has used up its share of the time to compile JSON output schemas.

Two remedies apply: retry later, or send fewer different schemas. For the form builder, the second points to a design change, such as having similar forms share one schema so that fewer distinct ones are sent.

The developer's handler should check the error code on each 429 `rate_limit_error`, since the same status also covers rate limits and the usage tier's monthly spend cap. A related case uses status 529, which can mean the API can't compile the schema right now and calls for a later retry.